Why is Claude active in a channel where your automation disabled it? Someone may have switched it on in claude.ai, and such a change holds until your pipeline (scripts or Terraform calling the Claude Tag API, in beta and restricted to Claude Enterprise) writes the value once more. claude.ai would have rejected that person's change had Claude Tag read-only mode, the organization setting limiting manual changes, been on.